# Worked Example: Tracing a Two-Entry Fallback Chain in the Claude API

Consider a beta `/v1/messages` request sent with the `server-side-fallback-2026-07-01` beta header, under which the thinking rules below apply. The request sets its thinking `type` to `between_tools` and opts in to server-side retries through `fallbacks`, which accepts either an array of `BetaFallbackParam` entries or the string `"default"`. This request uses an array, with placeholder model names:

```json
{
  "fallbacks": [
    { "model": "<model-b>" },
    { "model": "<model-c>" }
  ]
}
```

Assume that the requested model supports fallbacks. Assume also that model B supports `between_tools`, while model C supports `disabled` but not `between_tools`.

**The requested model declines for policy reasons.** That decline is the condition that triggers a retry on a substitute model.

**The server tries model B.** Entries are taken in order, so the first one comes first. It leaves out `thinking`, and model B supports the request's `type`, so the attempt uses the request's `thinking`.

**Model B also declines.** The server moves on to the second entry.

**The server tries model C.** This entry omits `thinking` too. The request's `type` is `between_tools`, which model C doesn't support, so the attempt uses `disabled` because model C supports it. Had model C supported neither type, the attempt would have used the thinking `type` that model C uses when a request leaves out `thinking`.

A third entry would be tried in the same way if model C declined as well.